**Q: So I've got a memory store in my workspace, and I'd love for my agent to actually use it while it works. How do I hook the two together?**

Attach the store to the session. In Claude Managed Agents, you add the memory store via the session's `resources[]`, and that mounts it as a directory. The agent gets read and write access to the directory, so it can consult the memories held there and also write to the store.

Notice that the attachment is made on a session, and that the agent sees the result as a directory. The store itself, a `memory_store`, is a named container for agent memories that is scoped to a workspace. If you want to check a store's details first, the Claude API's beta endpoint `GET /v1/memory_stores/{memory_store_id}` returns them.